**The `\\@` escape in JSON bodies for `ant`**

`\\@` at the start of a JSON string tells Anthropic's `ant` CLI to treat the `@` as a literal character. It is needed because `ant` reads a stdin string that begins with `@` as a file reference and sends that local file's contents to the Claude API.

```json
{"system": "@./prompt.txt"}
```

The body above sends the file, and the one below sends the text itself.

```json
{"system": "\\@./prompt.txt"}
```

Apply the escape to strings whenever a body can hold text you don't control, or that text could name a local file and leak it.